`Update`, `Set` and `List` follow consistent conventions in the Anthropic Go SDK's beta organization services for Claude Code RBAC (role-based access control) group managed settings and for ClaudeTag Slack channels, Slack workspaces and bundles. `Update` and `Set` send HTTP POST, not PUT or PATCH. `List` returns `pagination.PageCursor`, a cursor-paginated result.

```go
// POST /v1/organizations/claude_code/managed_settings/rbac_groups/{rbac_group_id}
settings, err := client.Beta.Organization.ClaudeCode.ManagedSettings.RBACGroups.Set(ctx, rbacGroupID, setParams)

// POST /v1/organizations/claude_tag/bundles/{bundle_id}
bundle, err := client.Beta.Organization.ClaudeTag.Bundles.Update(ctx, bundleID, updateParams)

// returns *pagination.PageCursor[anthropic.BetaClaudeTagBundle]
page, err := client.Beta.Organization.ClaudeTag.Bundles.List(ctx, listParams)
```